Image resizing and tool search, grouped together as input trimming, lowered the cost of an already cached triage agent in Anthropic's August 19, 2026 measurement on Claude Sonnet 5. With prompt caching alone, a run of the 20-issue job cost $0.57 USD; adding input trimming brought it to $0.42 USD, a 26% cut. The long variant of the job went from $1.38 USD to $1.09 USD, which is 21% less. Each figure is the mean of three runs at Claude Sonnet 5's list prices, with thinking left at the model's default.